Content Credentials (C2PA), the signed provenance metadata on files that Claude generates, are added at the moment Claude creates a file. They therefore apply only on platforms that offer Claude's file generation features. Those platforms are the Claude apps and the Claude Platform (API), including Claude Platform on AWS and Claude in Microsoft Foundry. Text watermarks follow a broader rule and appear for supported models accessed through AWS, Google Cloud, or Microsoft Foundry.